`{{key}}` templates in the Claude Office add-in's config expand in a single place: the `url` and `headers` values of an `mcp_servers` entry. Any other value is taken exactly as written, so a `{{...}}` placed there stays literal. That includes `bootstrap_url`, the address of the admin-hosted bootstrap endpoint. The claude-for-msft-365-install bootstrap guide therefore says to tell users apart by the Entra token that the endpoint validates, not by a templated URL.